A food bank is shutting down its volunteer-roster experiment, built in Go with Managed Agents on Claude Models on Google Cloud (Anthropic managed). Two things are still active: one agent session working through next month's shifts, and a deployment that runs on a schedule. The developer wants both gone by tonight.

Each has its own procedure. For the session, he sends a `user.interrupt` event by itself, with no other events alongside it. Once the session is `idle`, he can archive or delete it. For the deployment, he pauses it or archives it.

Revoking the creator's Google Cloud access is no shortcut for either. The platform checks access when a session or deployment is created, not while it runs, and a deployment doesn't re-check its creator's access on each scheduled run.